**Q: Which library gives me App Attest for the Claude API? Is it stable?**

The library is Claude for Foundation Models, a Swift package at github.com/anthropics/ClaudeForFoundationModels. That package is how iOS and macOS apps use App Attest, the method by which a genuine installation of your app proves itself through Apple's service and receives a short-lived token for calling the Claude API from the device.

It isn't stable yet. The package is in beta, it requires the OS 27 betas, and its APIs might change while the beta lasts. Plan to develop against those OS betas, and expect that your Swift code may need adjusting as the package changes.